**Our tunnel in claude.ai dates back to the research preview. I assume the Claude Enterprise MCP tunnel checks work on it like any other tunnel?**

Only if it runs release 3.0.0 or later. You can recognize a research preview tunnel from its page in claude.ai: it shows a **Beta** badge or **Beta token**, or it has no **Connect tokens** section. When such a tunnel is on a release earlier than 3.0.0, the checking instructions don't apply to it. In that case, follow the procedure for upgrading from research preview, or contact your Anthropic account team.